**Blocking a tool call from a hook**

Preventing a tool call from going ahead in the Claude Agent SDK means returning a denial from a `PreToolUse` hook callback. The denial echoes the event name from the input, states the decision `"deny"`, and gives a reason such as `"Cannot modify .env files"`. These three values go in `hookEventName`, `permissionDecision`, and `permissionDecisionReason`, all wrapped in `hookSpecificOutput`. In TypeScript:

```typescript
const preInput = input as PreToolUseHookInput;
return {
  hookSpecificOutput: {
    hookEventName: preInput.hook_event_name,
    permissionDecision: "deny",
    permissionDecisionReason: "Cannot modify .env files"
  }
};
```